**How to import an existing workspace membership into Terraform**

When a user already belongs to an Anthropic Workspace, the membership can be imported into the `anthropic_workspace_member` resource of the Anthropic Terraform provider. This resource represents a user's membership in a Workspace. The provider is in public beta, so breaking changes that require configuration updates are possible.

1. **Install the provider.** Use `source = "anthropics/anthropic"` in the configuration and run `terraform init`, which installs it from the Terraform Registry. No other source address is official. A provider runs with access to your Anthropic credentials, and one installed from a different address could read them.

2. **Gather two IDs.** The import needs the ID of the Workspace and the ID of the User.

3. **Write the resource block.** An `anthropic_workspace_member` block has three required string arguments, namely `workspace_id`, `user_id` and `workspace_role`, and none of them can be left out.

4. **Run the import.** The import ID puts the workspace ID first, then a slash, then the user ID:

```shell
terraform import anthropic_workspace_member.example_workspace_member '<workspace_id>/<user_id>'
```

Here `example_workspace_member` is the name given to the resource block, and the two bracketed placeholders are swapped for the real IDs.

The import ID differs from the resource's `id` attribute. That attribute, the only read-only one on `anthropic_workspace_member`, is a String holding the ID of the User. The import command asks for more than that value, because its ID combines the workspace ID and the user ID in the form `<workspace_id>/<user_id>`.